**Questions about the Xero path of the month-end-prep skill**

The month-end-prep skill belongs to Anthropic's Small Business plugin. These answers cover points that can be misread when the ledger is Xero.

*Can the bank transactions tool serve as the month's register?*
It cannot. The Xero connector's `get_bank_account_transactions` returns bank-feed lines, and its own description warns against treating it as the monthly register. It shows what has and has not been matched. The coded detail is on bills and invoices.

*How does an accountant learn what the close covered?*
The packet says so. Its "Reconciled" line reads "Xero (ledger: bills, invoices, and bank transactions for the month)". The wording signals that the register was assembled from documents plus bank lines, as opposed to being exported as a single report.

*Why might every bill appear to have no receipt?*
Xero stores attachments on the bill or invoice, and the `has_attachments` field reports them. That field is returned only if `include_line_items=true` is passed to `get_bills` and `get_invoices`. Without the parameter the field is missing, and all documents look receipt-less.

*Are payment processor fees still verified?*
Yes. Processor bank lines that are already reconciled are matched net-to-net against the processor's settlement report for fee verification. The settlement CSV path is retained for a processor that has no bank feed, or for an owner who wants fees checked.

*What happens to a payout that has no bank line?*
A feed that was never set up, or a manual bank, can leave a payout with no bank line at all. Such a payout falls back to the CSV match in the skill's paypal-settlements.md file.